PowerShell users can't strip a variable with `env -u`, which matters when signing out of Anthropic's `ant` CLI. Starting with 2.9.0, signing out revokes tokens, and a proxy or gateway listed in `ANTHROPIC_BASE_URL` may receive them if the variable is still set. Assigning `$null` removes it, but the change persists in that window, so a new window is the place to do it. The full line is `$env:ANTHROPIC_BASE_URL = $null; ant auth logout`. It deletes the active profile's tokens, and adding `--all` deletes every profile.